On a Claude model that always thinks, lower effort is the way to minimize reasoning: leave `thinking` out of the request and reduce `output_config.effort`. If no up-front thinking is a firm requirement, use a model that can turn it off. The Claude API tells you that you have such an always-thinking model by rejecting `"disabled"` and `"between_tools"` alike with a 400 error that names the type you sent. For `"disabled"` it reads:

```text
"thinking.type.disabled" is not supported for this model. Use "thinking.type.adaptive" and to minimize thinking, set "output_config.effort" to "low".
```